Custom skills in a personal Claude account have no migration path to a Team or Enterprise organization. They stay in the personal account and are deleted with it after the move. To keep one, download it before migrating: go to Customize > Skills, click the skill to open it, click "..." and select "Download." Repeat this for each skill you want, since the closed account can't be opened later.